**Q: Claude flagged my incident as `stale` in our oncall-kit channel. So it closed it on me, right?**

No, the incident is still open. In the lifecycle sweep of Anthropic's oncall-kit, a scheduled routine that checks open incidents for abandonment, `stale` is a nudge to close the incident or post an update, never a closure. It is the one state the Claude agent reports on its own. The flag means Claude found three independent signs of abandonment: the thread was quiet past the policy window, nothing in the alert feed named the incident, and the symptom was absent from the latest *finished* run. Every stale flag comes with a one-line evidence summary, so disputing it is cheap.